An on-call engineer has been guessing whether Claude API traces are arriving by refreshing the monitoring tool and looking for new entries. He wants a direct answer about when a delivery last worked and what went wrong last.

The beta Claude API endpoint Retrieve a Telemetry Destination, `GET /v1/organizations/telemetry_destinations/{destination_id}`, reports the most recent delivery results for a destination, meaning the OTLP/HTTP endpoint that receives OpenTelemetry spans. The results sit under `delivery_health.traces`, which has three fields: `last_error`, `last_error_at`, and `last_success_at`.

```json
{
  "delivery_health": {
    "traces": {
      "last_error": "last_error",
      "last_error_at": "2019-12-27T18:11:19.117Z",
      "last_success_at": "2019-12-27T18:11:19.117Z"
    }
  }
}
```

The values above are placeholders. He compares the two timestamps in his real response to see whether the error or the success came later, then reads `last_error` for the error itself.